**Running Claude Code in a microVM that has a Docker daemon**

A developer may want virtual machine separation for Claude Code and also a Docker daemon that belongs to the isolated environment. A microVM with its own daemon provides that combination: the VM boundary surrounds the entire Claude Code process, and the daemon is the microVM's own. Docker offers this as a separate, standalone product named Docker Sandboxes, which is able to host Claude Code in such a microVM.